`groups` is the key in the Telegram plugin's `access.json` that lists the Telegram groups in which the Claude Code bot is active. Its value is an object. Each key is a supergroup ID, a negative number with a `-100` prefix, and each entry holds two fields, `requireMention` and `allowFrom`. An empty object makes the bot DM-only.

```jsonc
"groups": {
  "-1001654782309": {
    "requireMention": true,
    "allowFrom": []
  }
}
```